**A wrong repository mount is reported early (Claude Managed Agents)**

Before a single token is consumed, a developer already learns whether a mount was set up incorrectly. Take a coding agent in Claude Managed Agents whose session mounts a GitHub repository with a faulty configuration. The fault does not wait until the agent starts working on the code. It comes up at session creation, the `sessions.create()` call, because that step resolves the session's resources.